# What to keep and what to reset between the responses of a turn

With Resumable Messages, a beta Claude API feature, one turn can consist of several responses. A streaming client holds state that lasts for one response and state that lasts for the whole turn.

**Reset for each response: the block buffers.** Every streamed response numbers its blocks from `index` 0, so a buffer keyed by index can't be shared. A block that paused at `index` 1 may return at `index` 0.

**Drop at a pause: the partial block.** The resuming stream resends it in full. Text that paused at "An ind" comes back as an empty `content_block_start`, a delta "An ind" marked `"replayed": true`, and a delta "ex speeds up" marked `"replayed": false`. The new block is built from all of these deltas. The partial block is recognized by `"incomplete": true` on `content_block_stop`, because a stream doesn't fill the `incomplete_content` field. The SDK's streaming helpers do that move, from `content` to `incomplete_content`.

**Keep for the turn: what the user has seen.** The display uses this record to skip a replayed delta whose output is already on screen.

**Keep for the turn: tool calls.** They can appear in any response. When a response with no `available` token stops with `tool_use`, its `content` joins the turn's `assistant` message, and client tool handling accounts for calls from earlier responses too.

**Don't hard-code: the incomplete types.** An `incomplete_content` item's type is `incomplete_` plus the block type: `incomplete_text`, `incomplete_thinking`, `incomplete_connector_text`, `incomplete_tool_use`, `incomplete_server_tool_use` or `incomplete_mcp_tool_use`. The set can grow, and `redacted_thinking` has no counterpart in it.